Organizations that want to check the assumptions of IDC's Anthropic-sponsored Claude Code study against their own numbers were pointed to three tools by Anthropic on December 3, 2026. Anthropic offered the study as a reference point for such evaluations. The tools were the Claude Code analytics dashboard with its Value tab, contribution metrics (in beta at that date), and, for eligible Claude Enterprise customers, smart reports.